**Q: A colleague told me the MCP Transports charter hasn't been touched since it was first written. True? And who leads that group?**

Your colleague missed an update. The changelog of the Model Context Protocol (MCP) Transports Working Group (WG) charter gained an entry dated 2026-11-06, after the initial charter of 2026-08-23. That entry recorded that the WG roster listed Shaun Smith and Kurtis Van Gent as WG Leads, and it linked to pull request 71 in the `modelcontextprotocol/transports-wg` GitHub repository. WG Leads act autonomously on meeting logistics and scheduling and on proposal prioritization within the group. They also triage and close in-scope SEPs, the proposals that go through MCP's SEP process, with documented rationale.